**Building an allowlist for a "no thinking" toggle. What goes in it, and is the feature ZDR eligible?**

Ten model IDs support turning off thinking on Claude Platform:

- Opus: `claude-opus-5`, `claude-opus-4-8`, `claude-opus-4-7`, `claude-opus-4-6`, `claude-opus-4-5-20251101`
- Sonnet: `claude-sonnet-5-5`, `claude-sonnet-5`, `claude-sonnet-4-6`
- Haiku: `claude-haiku-5-5`, `claude-haiku-4-5-20251001`

The feature is ZDR eligible, although restrictions apply to Covered Models. Your toggle also needs the right value per model: Claude Sonnet 5.5 takes the `between_tools` thinking type, while Claude Opus 5 and Claude Haiku 5.5 take `disabled`, all three at `high` effort or lower. Leave Claude Sonnet 5.6 off the allowlist, because thinking is always on for that model.